Claude for Financial Advisors, Anthropic's plugin of ready-to-run workflows for Claude Cowork, is installed with two commands run in order. The first adds the GitHub repository `anthropics/claude-for-financial-advisors` as a plugin marketplace, and the second installs the plugin by its name, `claude-for-financial-advisors`:

```
claude plugin marketplace add anthropics/claude-for-financial-advisors
claude plugin install claude-for-financial-advisors
```